Risks to a trial's critical data and processes that are both important and likely are the ones monitoring should ordinarily aim to prevent or mitigate, and a risk assessment is how they are identified. That is the focus that the NIH/FDA protocol template for Phase 2 and 3 trials, bundled with the clinical-trial-protocol skill in the anthropics/healthcare GitHub repository, sets in Section 10.1.7 for a separate clinical monitoring plan, abbreviated CMP.